In a large organization, an admin can edit a plugin, a skill or a bundle on the admin pages without waiting for the channel list to finish loading. Anthropic's Claude changelog states that these three kinds of edits also work during loading. The statement appears in the beta entry for Claude Tag dated Oct 20, 2026, titled "Set up Claude for a public Slack channel before it joins".